Granting `read:compliance_user_data` to a Compliance Access Key lets it read chats, files, projects, project attachments, sessions, users, and group members through the Compliance API. The key is created in claude.ai, and a Console Admin API key from Claude Console can't carry this scope. An integration that also performs deletes needs a second scope on the key, `delete:compliance_user_data`.